# How to test the S3 and Redis session store adapters in the Claude Agent SDK for Python

The Claude Agent SDK for Python includes reference `SessionStore` adapters that mirror session transcripts to an external backend. They are examples to copy into your project, neither packaged nor maintained as production code. The S3 and Redis adapters each have two levels of tests: unit tests against an in-process mock, and a live end-to-end suite against a real server.

**1. Install the optional dependency group.**

```bash
pip install -e '.[dev,examples]'
```

**2. Run the mocked unit tests.** S3 is simulated with `moto` and Redis with `fakeredis`, both inside the test process.

```bash
pytest tests/test_example_s3_session_store.py -v
pytest tests/test_example_redis_session_store.py -v
```

**3. Run S3 against a real backend.** The live suite works with an S3-compatible server, and MinIO is a quick local choice. It stays skipped until the `SESSION_STORE_S3_*` variables are set. Create the bucket once before the first run.

```bash
docker run -d -p 9000:9000 minio/minio server /data
docker run --rm --network host minio/mc \
    sh -c 'mc alias set local http://localhost:9000 minioadmin minioadmin && mc mb local/test'

SESSION_STORE_S3_ENDPOINT=http://localhost:9000 \
SESSION_STORE_S3_BUCKET=test \
SESSION_STORE_S3_ACCESS_KEY=minioadmin \
SESSION_STORE_S3_SECRET_KEY=minioadmin \
    pytest tests/test_example_s3_session_store_live.py -v
```

Every run picks a random key prefix and deletes all objects beneath it on teardown.

**4. Run Redis against a real server.** One variable, `SESSION_STORE_REDIS_URL`, enables this module.

```bash
docker run -d -p 6379:6379 redis:7-alpine
SESSION_STORE_REDIS_URL=redis://localhost:6379/0 \
    pytest tests/test_example_redis_session_store_live.py -v
```

These tests write under a random `test-{hex}` prefix and clear it with `SCAN` and `DEL` when they finish.

Both Python adapters mirror reference code in the TypeScript SDK: the S3 adapter found in `examples/session-stores/s3/`, and its `RedisSessionStore` implementation.